Yesterday Kofi opened `/plugin` in Claude Code and found his team's Terraform plugin at the very top of the Discover tab, labelled `suggested for terraform commands`. Today, on the same laptop, it sits further down the list, and he wonders whether something broke.

Nothing did. When a plugin's `relevance` signals match the session, Claude Code pins it above the other Discover results with an annotation naming the signal that matched. A working-directory match, for instance, reads `suggested for this directory`. The pin is shown once, the first time the user opens the tab while the signals match. Claude Code notes this in `~/.claude.json`, and from then on the plugin keeps its normal position whenever `/plugin` is opened on that machine. Kofi can still install it with `/plugin install terraform-helpers@your-marketplace`.